To authenticate a Linux Meeting SDK bot with its JWT token, the partner-built Zoom plugin for Claude shows four moves in its "Transcription Bot (Linux)" guide. First, `jwt_token` is set on an `AuthContext`. An `IAuthService` is then obtained, and an `IAuthServiceEvent` delegate named `MyAuthDelegate` is attached so that its `onAuthenticationReturn` callback receives the result.

```cpp
CreateAuthService(&auth_service);
auth_service->SetEvent(new MyAuthDelegate());
auth_service->SDKAuth(auth_ctx);
```

The final move, passing the context `auth_ctx` to the service, is the `SDKAuth` call.